A technical writer named Priya maintains a script that lets Claude work on her manual's files through the Claude Messages API. She moved to a newer tool version by changing only the date in `type`, and her handler still looks for the old tool name.

Each text editor tool version in the `tools` array has a fixed `type` and `name` pair. The type `"text_editor_20250124"` goes with the name `"str_replace_editor"`. Both `"text_editor_20250429"` and `"text_editor_20250728"` go with `"str_replace_based_edit_tool"`. The name is how the model calls the tool and how the tool appears in `tool_use` blocks, so Priya must update it in the declaration and in the code that matches those blocks.

Her old entry:

```json
{"type": "text_editor_20250124", "name": "str_replace_editor"}
```

Her new entry:

```json
{"type": "text_editor_20250728", "name": "str_replace_based_edit_tool"}
```